Ten balance sheet lines in a three-statement model come from a 10-K or 10-Q's Consolidated Balance Sheets:

| Model | Filing |
|---|---|
| Cash | Cash and cash equivalents |
| AR | Accounts receivable, net |
| Inventory | Inventories |
| PP&E (Net) | Property, plant and equipment, net |
| Total Assets | Total assets |
| AP | Accounts payable |
| Current Debt | Short-term debt / Current portion of LT debt |
| LT Debt | Long-term debt |
| Retained Earnings | Retained earnings |
| Total Equity | Total stockholders' equity |

The pairings appear in `references/sec-filings.md` of the 3-statement-model skill in Anthropic's anthropics/financial-services repository.